**How does the Zoom Cobrowse SDK decide which form fields an agent is not allowed to see?**

By CSS selectors. The feature is called privacy masking, and it hides sensitive form fields from the agent during a co-browsing session. The fields to hide are identified with CSS selectors, the same kind of patterns that stylesheets use to target page elements. The zoom-cobrowse-sdk skill, part of the Zoom plugin in Anthropic's knowledge-work-plugins repository, sums it up as "CSS selector-based masking of sensitive form fields" and links to a Privacy Masking guide at `examples/privacy-masking.md`.